A strict firewall around a self-hosted sandbox does not control which sites a Claude Managed Agents (beta) agent searches or fetches. The reason is location: searching and fetching are carried out on Anthropic's servers, beyond the firewall's reach. The control that does work is the domain list on each of the two web tools, `web_search` and `web_fetch`, such as an `allowed_domains` allowlist.